**Identifying an MCP tunnel release on Docker Compose**

To work out which release of the Claude Enterprise MCP tunnel stack a Docker Compose host is running, look at the digests of its images and match them to a published release. As an example, a `tunnel-client` digest of `sha256:c2c8d7e0b49f5cd892d76e9912d87a7c543d929425637d7d2fa7a57d1444f94b` belongs to release 3.0.0. The place to read these values is the `.env` file inside the deployment directory.